**"Scripts the validator couldn’t follow"**

**Scripts the validator couldn’t follow** is a reviewer hold in the Claude plugin directory, whose validator follows only plain shell scripts. It applies when a hook, an MCP or LSP server command, or a `` !`…` `` line in a skill or command runs a non-shell file from the plugin, passes a whole directory to an interpreter, or runs a shell script that itself runs another file. Scripts that `SKILL.md` only tells Claude to run are exempt. Avoid the hold by keeping hook and server logic in shell scripts that name each path as `${CLAUDE_PLUGIN_ROOT}/<file>`, using Claude Code's variable for the plugin's installation directory.